Enrollment links to Anthropic's Verification Portal are short-lived, lasting about an hour from creation. They let an end customer link a Claude Platform user profile to their Anthropic organization, and they work best when generated at the moment the customer asks, such as on a button click in your product. Creating one in advance and emailing it risks it being read too late. If no admin or owner opens it and logs in before expiry, the portal displays **This invitation has expired** and directs the customer to request a new link from you.